Three objects, built one after another, make up the usual setup of a Zoom Cobrowse integration. A server-side record of the customer session comes first. The token for the customer role (`role_type=1`) follows it, and the token for the agent role (`role_type=2`) is created last. This ordering, said to hold for most real implementations, is laid out in "Two Roles Pattern", a guide in the cobrowse-sdk skill of the partner-built Zoom plugin in Anthropic's knowledge-work-plugins repository.